**Q: If I send DELETE on a Drive file through the API, it goes to the trash and I can pull it back out later, yes?**

No. In the Google Drive API v3, `DELETE /files/{fileId}` deletes the file permanently and bypasses the trash. The endpoint reference in the google-drive-api skill, part of the google-drive plugin in anthropics/claude-tag-plugins, says to prefer a metadata update that marks the file as trashed:

```
PATCH /files/{fileId}
Content-Type: application/json

{"trashed": true}
```

Don't confuse the per-file delete with a second endpoint that looks similar. `DELETE /files/trash` names no file ID, and it empties the user's trash.